Unsure whether his teammate had finished provisioning the server for their marina's berth-reservation tool, Tomas hesitates to repeat the command, fearing a duplicate tunnel.

Repeating it is safe with MCP tunnels on Claude Platform (research preview). The `setup init` command, run as `docker compose run --rm setup`, is idempotent over `data/`. A re-run reuses the tunnel ID and CA already stored there and never creates a second tunnel.

His other idea, emptying `data/` to start clean, has consequences. A new CA is generated and registered only in two cases: when `data/` is empty, or when `TUNNEL_ID` has changed. In those cases the cap of two active certificates applies. If both slots are filled, he has to revoke one certificate in the Claude Console before running setup. Tomas leaves the directory alone and re-runs the command.